# Reading versus writing plugins and connectors in Claude Enterprise

Access to an organization's plugins and connectors divides along one line: Compliance Access Keys read, and Enterprise Admin API keys write. The resources themselves live in the Admin API. Plugins and plugin marketplaces belong to its Plugins API, while connectors and members' requests for them belong to its Connectors API, a Claude Enterprise beta that excludes organizations with HIPAA readiness enabled. The Compliance API serves neither, yet a Compliance Access Key holding `read:compliance_org_data` may call the read endpoints of both for as long as the Compliance API is on.

On the plugin side, the reading allowance is broad. The key can list and retrieve plugins, list and retrieve a plugin's versions, download the files of a version, list a plugin's installation settings and its shares, and list and retrieve marketplaces. Traffic from these calls is charged to the Admin API's rate limits, not the Compliance API's.

Writing requires the other key and a specific scope. Creating, changing or deleting a plugin, or altering its installation settings or a marketplace's settings, takes an Enterprise Admin API key with `write:plugins`. Approving or denying a connector request, or setting or removing a block on requests, takes one with the write scope for connector requests.

The Activity Feed, the organization's record of events, says very little about the reading side. Connectors API reads generate no activity. Among Plugins API reads, one kind can be recorded: downloading a plugin's files from a member's personal marketplace, which appears as `claude_plugin_archive_accessed`. A team that wants a record of the listings and lookups its tools performed therefore has to log them itself.